A support agent for a yoga-studio newsletter tool needs a quick way to answer "why can't you charge us?" Engineering has already confirmed that the profile and credential in the request are right, yet the Claude API returns `403` `user_profile_billing_not_authorized`.

With Claude Platform OAuth linked billing (beta), the next clue is the connection status for the app you expect:

- `not_connected`: the studio hasn't linked through this app. A link made only through another app, such as a separate test app, doesn't count.
- `disconnected`: the connection has ended. `last_revoked_reason.type` says why, and the profile shows as **Unlinked** on the User profiles page.

Either way, the studio has to link through this app before it can be charged. Until then, a request can bill only you, using `bill_to: "self"` in `billing_policy`.